**Where the message format goes in the PHP SDK**

The message format belongs in `output_config`, not `output_format`, in the Anthropic PHP SDK following a migration on 2026-01-30. That migration came with support for Structured Outputs in the Messages API, and both shipped in version 0.5.0. PHP users had been able to use structured outputs as a beta since 2025-11-24, when version 0.4.0 was released.